**Triage notes: two causes and one shortcut in a Claude Mythos 5.2 coding agent**

The agent calls Claude Mythos 5.2 through the Claude API. This model has preserved thinking, meaning that a replayed `thinking` block must match the system prompt, tool set and messages that produced it. Captures showed two causes of mismatch.

**Cause A: tools from an MCP server.** The agent's code never rewrites `tools`, but it does not pin the list that the server supplies. The list can therefore differ between requests of a single conversation, which makes it an indirect edit. A tool set that changes mid-conversation is Tier 2 (fixable) on the migration's severity scale of 0 to 4.

**Cause B: a per-turn reminder.** The agent injects a reminder and strips it on the next request. This is also Tier 2.

**Ordering.** One engineer wanted to label the longest broken session as the most severe. Severity tiers do not work that way: each belongs to a cause, whichever conversations it hits. Ranking goes by tier, and lost reasoning decides the order only inside a tier. Because A and B share Tier 2, the tiebreak applies, and B goes first since it lost more reasoning in the captures.

**Proposed shortcut: turn on `drop_block`.** This opt-in behavior makes the API discard mismatched blocks where it would otherwise return the default 400 error. The real choice is between a failure the team can see and reasoning lost without a signal. The Claude Fable 5.2 migration guide describes dropping as a stopgap, so the team keeps both fixes on the plan whether or not it opts in.